Building a product good enough that other teams want to build on it, instead of stopping anyone from doing what they want, is how CTO Rahul Sengottuvelu described Ramp's handling of agent automations. Asked by Boris Cherny in Anthropic's Office Hours series whether a central team is responsible for them, he said the work has been very decentralized and that competing harnesses exist and are welcome. Certain teams still maintain shared abstractions. His example was the one that serves as bedrock for many of the automations, maintained by the team behind Ramp's background agent, Inspect.